# Troubleshooting failed calls to `rbac_group_default`

This entry covers failures from `GET /v1/organizations/claude_code/managed_settings/rbac_group_default`, the Claude API endpoint named Get RBAC Group Default Claude Code Managed Settings. It reads an organization's default Claude Code managed settings.

## Symptom: the request returns `404`

Two conditions produce this status even when the URL is correct. First, check whether the request included `anthropic-beta: ce-claude-code-managed-settings-2026-10-06`, which is mandatory on every call. If the header is present, check whether the organization is enabled for this beta. The Claude Code Managed Settings API is in beta, and availability is limited to Claude Enterprise organizations.

## Symptom: the request returns `400`

Read `error.details.error_code` in the response body. The endpoint has two error codes of its own, and since both use HTTP status 400, the status alone does not distinguish them:

| `error.details.error_code` | HTTP status |
|---|---|
| `cmek_feature_unsupported` | 400 |
| `cmek_key_disabled` | 400 |

With `cmek_feature_unsupported`, the stored settings document currently can be neither read nor replaced, so overwriting it is not a fix. If you want to keep the settings, contact support. If you no longer need them, delete the group's settings or clear the default.

## Symptom: some other failure

Like any method of the Claude API, this endpoint can also return the general HTTP errors. An error handler should therefore keep a fallback path for failures that carry neither of the two codes in the table.